# Review comments on a draft vendor summary: Claude Compliance API integrations

A colleague drafted short descriptions of three platforms that integrate with the Claude Compliance API, the interface through which security tools obtain Claude activity data for Claude Enterprise plans and Claude Platform customers. Each line needed a correction.

**Draft:** "Willow only keeps a log of what agents did."

**Comment:** The audit trail is just one part. Willow assigns every AI agent an identity and grants it permissioned access to the right tools and skills, and the full audit trail comes with that. Mention identity and access first.

**Draft:** "Zscaler is the choice for tracking which models the company uses."

**Comment:** That capability belongs to Wiz. By integrating through the Compliance API, Wiz tracks model usage across the enterprise and maps identity relationships. Move the claim to the Wiz entry.

**Draft:** "Zscaler just stores Claude logs."

**Comment:** This understates it. Zscaler's Data Security and DLP (data loss prevention) workflows give administrators a detailed analysis of the organizational data and activity logs extracted from Claude, which helps them strengthen their data protection programs. The result is quicker enforcement against data loss over multiple exfiltration channels.

**Draft:** "All Claude customers get the same data in these tools."

**Comment:** The data depends on the product. Claude Enterprise exposes conversation content such as chats, uploaded files and projects, plus session content and activity feed events. On Claude Platform the Compliance API provides activity feed events and leaves out prompts and model responses. Add that exception before circulating the summary.